In a ski-trip conditions agent, the developer keeps a single timer line inside the opening message and overwrites it on every loop. The agent sees the time, but the start of the conversation changes with each call.

The pattern Anthropic measured with Claude Opus 5.5 on the Claude API appends instead of overwriting. Before every request, including the very first, the harness adds the elapsed time in whole seconds to the end of the newest `user` message:

```text
[elapsed 252s]
```

Stamps from earlier turns are never edited or removed. That matters for prompt caching, which reuses the unchanged beginning of a prompt: with the old stamps left in place, the cached prefix still matches on the next request. The system prompt needs no change at all, so the developer can delete the overwriting logic and leave those instructions as they are.